A developer at a bicycle rental company wants to try out an agent that answers route questions. It is a single afternoon's experiment, and she has no wish to set up resource files in her repository.

The `ant` CLI, which exposes every Claude API resource as a shell subcommand, supports one-off provisioning of Managed Agents. The command `ant beta:agents create <<'YAML'` creates the agent from a YAML body read on stdin. A later change uses `ant beta:agents update --agent-id ... --version N`. The `beta:` prefix sets the right `anthropic-beta` header automatically.

The cost is bookkeeping, since she keeps track of the resource IDs herself. The alternative, `ant apply`, syncs resources from files and tracks them in `claude-lock.json`. It cannot adopt an agent made with `ant beta:agents create`, and a file describing that agent creates a second one.